**Sizing and pacing canned replies in a gateway load test**

By default a load-tested Claude apps gateway streams about 750 tokens of canned text over 9.5 seconds. The size comes from `reply_tokens` (a whole number, 1 to 100000) and the pace from `reply_seconds` (0 to 600, with `0` delivering the whole reply immediately). Non-streaming requests get their reply at once regardless. To park these values with testing off, write `enabled: false`; omitting `enabled` stops the gateway from starting. All three sit in `gateway.yaml` under `load_test_mode`, which needs Claude Code v2.1.282 or later and must stay off where developers work.

```yaml
load_test_mode:
  enabled: false
  reply_tokens: 750
  reply_seconds: 9.5
```